`build-zoom-contact-center-app`, the Zoom Contact Center reference skill of the partner-built Zoom plugin, has six high-level scenarios. The last three are campaign-driven channel selection among chat, ZVA, video and scheduled callback; a rejoin flow for dropped video engagements on mobile; and a Smart Embed CRM softphone with postMessage event contracts. Further detail is in the skill's file `scenarios/high-level-scenarios.md`.